A developer building an agent on the Claude API after February 17, 2026 can leave beta headers out for a large part of the tool lineup. Searching the web, fetching from the web, running code in a sandbox, calling tools from code, discovering tools on demand, supplying examples of tool use, and using memory were all open without that opt-in header by then. The matching features are the web search tool, web fetch tool, code execution tool, programmatic tool calling, tool search tool, tool use examples, and memory tool.